**One contact for requesting approval and another for status?**

*Filling in the contacts table for our Enterprise Frontier Safeguards rollout. I have separate rows for "request profile approval" and "check on approval." Who goes in each?*

The same entry fills both rows: your Anthropic account team. That team handles requests for Enterprise Frontier Safeguards (EFS) approval of a whole-application user profile, and it's also where you follow up on an approval.

Organizations without an account team contact the Anthropic sales team at https://claude.com/contact-sales.

This holds for either way of getting the profile on Claude Platform. If you created an `application` user profile, you request approval for it. If the Claude Console created or selected the profile after your No answer about end users, you wait for approval and can follow up.